Getting started with Claude's app on an Android device begins with a download from Google Play. That is the step Anthropic pointed users to on July 16, 2024, when it extended Claude to Android in addition to the web and iOS. The item to download there is the Claude Android app, which Anthropic said at the time was free.